The worker process behind a log-analysis service hangs on every job. It creates a session with the task included, then blocks until it sees the agent change from waiting to working. The analysis gets done, yet the worker never notices that it began.

In Claude Managed Agents, a non-empty `initial_events` array (events sent at session creation) starts the agent loop within the create call. The session is born in `running` and skips `idle` on the way there, so a client watching for an `idle -> running` transition waits forever. The fix is to read `status` from the create response, shown here in the Python SDK:

```python
session = client.beta.sessions.create(
    agent=AGENT_ID,
    environment_id=ENVIRONMENT_ID,
    initial_events=[
        {"type": "user.message", "content": [{"type": "text", "text": "Summarize last night's errors."}]},
    ],
)
print(session.status)
```